Nadia enters a response date that is much later than usual because tolling applies in her case. The clinic's tracker pauses and questions it, though it accepted her previous entry silently. She asks why.

This is the sanity check in the `deadlines` skill of Anthropic's claude-for-legal legal-clinic plugin. It compares the entered due date with the triggering-event date plus the typical range for that deadline type. A date inside the range is written without comment, since the check exists to catch errors. A date outside it by a material margin makes the skill stop before writing and ask the student to re-check against the rule cited in the band file and the jurisdiction's computation-of-time rule. If Nadia confirms her date is right because of a local rule exception, atypical triggering event, tolling or waiver, it is added as-is. Otherwise she recomputes and re-runs `/deadlines --add`.